# Comparing the three debugging utilities in Anthropic's computer use reference implementation

A misbehaving Claude computer use agent can have a fault in its harness, in its screenshots, or in the model. Anthropic's reference implementation, described in its May 13, 2026 best-practices guide, includes three side utilities for telling these apart, and Anthropic suggests reaching for them before adding logging.

| Utility | Start command |
|---|---|
| Trajectory viewer | `streamlit run viewer/app.py` |
| Tool debug panel | `uvicorn debug.server:app --reload` |
| Localization playground | `uvicorn localize.server:app --reload --port 8001` |

The **trajectory viewer** looks back at a finished run. It loads a recorded trajectory and steps through the agent's turns, showing screenshots, thinking, tool calls, and usage for each step. It is best after a failed run, for answering "what did the model actually see, and what did it decide?"

The **tool debug panel** tests tools one at a time. Its small web UI can take a screenshot, capture click coordinates, type, scroll, and zoom, which helps confirm that the capture pipeline and coordinate scaling produce what the developer expects.

The **localization playground** isolates pointing. A developer uploads any image and asks the model to point at a target, and the predicted coordinates are drawn on the image at both display and native resolution. Anthropic calls it the fastest way to diagnose whether a click miss is a resize bug, a coordinate-scaling bug, or a genuine model error, and finds it especially useful for reproducing a customer's bad-click report in isolation.

A working integration needs none of the three. They are aids for when the default loop of logging, re-running, and reading transcripts isn't fast enough.